**Showing what should happen and what does happen**

Status 200 with a successful login and redirect is what the sample app should produce. What it returns is status 500 with an "Authentication failed" message, leaving the user on the login page. This contrast, along with a numbered path that runs from launching the application to seeing the error, is written out for Claude Code in the content-rich debugging prompt example of Anthropic's guide "Scaling agentic coding across your organization".